A 5x year-over-year increase in team productivity is one of the results Anthropic reported on January 26, 2026 when describing how its marketers build with Claude. The gain was attributed to web development workflows that the team had built. That team was Digital Marketing, one of five groups listed in an article from the "How Anthropic uses Claude" series.